After a successful trial, a customer-support software vendor wants its ticket-triage plugin applied across all staff from a Python script, instead of group by group.

The Plugins API for Claude Enterprise has an organization-wide installation setting, the value that controls who can use an organization-owned plugin across the whole organization. In the Python SDK, pass the string `"organization"` as the first argument, which is the target, along with the plugin's ID and the preference:

```python
client = anthropic.Anthropic()

setting = client.organization.plugins.installation_settings.update(
    "organization",
    plugin_id="plugin_01Hq3vX8kZcN2mB7pR4tY9wL",
    installation_preference="required",
)

print(f"plugin_id: {setting.plugin_id}")
print(f"installation_preference: {setting.installation_preference}")
```

The call needs an Enterprise Admin API key with the `write:plugins` scope. It returns an object carrying `plugin_id` and `installation_preference`, so the script can print both to confirm what was set.